**Can a Free plan user connect tools to Claude?**

Someone using Claude without a paid plan can still link Claude to their tools and data. One custom connector may be added on a Free plan. That allowance comes on top of something no plan is excluded from: all Claude plans, Free among them, have access to the Connectors Directory.